**Q: Our sessions are throwaway, and disk is tight. Can idle files be cleared after half a day on the Docker Compose stack for self-hosted Claude Managed Agents?**

A: Yes. Set `CMA_SANDBOX_WORKSPACE_KEEP` in the stack's `.env` file. It controls how long an idle session keeps its volume and takes days or hours, such as `30d` or `12h`:

```bash
CMA_SANDBOX_WORKSPACE_KEEP=12h
```

The other idle-time variable in `.env`, `CMA_SANDBOX_MAX_IDLE`, does a different job. It sets how long a sandbox keeps running after a turn, and its default is 1 minute. A stopped sandbox leaves the volume in place. Before you shorten the retention time, remember that a session that continues without its volume gets new clones of its repositories and none of its other files.